"Invalid JSON" is the error a farm co-op's share allocator keeps throwing. Its setup can't use structured outputs, the feature that makes response text match a JSON schema, so the prompt simply asks Claude Sonnet 5.5 for JSON. The developer suspects bad answers, then opens a reply and finds paragraphs dividing up the harvest, followed by a correct object.

That shape is common. When JSON is requested in the prompt for a task needing a few steps of working out, Claude Sonnet 5.5 often works the problem out in the response text and writes the JSON at the end. The JSON usually holds the right answer. What fails is a parser that expects the whole response to be JSON.

Two things help. The allocator can parse the last JSON value in the `text` blocks. It can also consider `xhigh` effort with adaptive thinking, where the model nearly always returns the JSON alone.